# Review comments on an Inference hooks launch plan

The plan under review introduces Inference hooks with file checks (beta) at a Claude Enterprise organization. Inference hooks hold content for an allow or deny verdict from the organization's AI security server.

> 1. Turn on **Check files** today; ship file rules next week.
> 2. The server drops prompt requests, since only files matter.
> 3. Turn on **Enforce verdicts**, then switch to **Shadow mode**.
> 4. Confirm blocking by uploading a `.txt` file right away.

**Line 1: reverse the order.** Until the server has rules for file frames (verdict requests for files), it normally returns `allow` for them, as the protocol directs for unrecognized frame types. Every file would pass that week, regardless of **Failure handling**.

**Line 2: answer prompts.** **Test connection** sends only a test prompt, and so do the recovery checks after the circuit breaker trips. With no answer, the breaker stays tripped until someone turns **Enforce verdicts** back on.

**Line 3: select Shadow mode first.** To evaluate verdicts on live traffic without blocking anyone, **Mode** should be **Shadow mode** before **Enforce verdicts** goes on. Write down the earlier **Mode** so it can be restored when the server's records look right.

**Line 4: change the file and the timing.** A deny blocks nothing in shadow mode, so run this test once enforcing, after about a minute's wait. Plain text and code files might get no file check; use another type that the rules deny, uploaded in a chat on claude.ai. Confirm both the refusal and the deny in the server's records. If the upload succeeds, inspect **Recent errors**, the rules, **Enforce verdicts**, **Mode**, **Requests inspected (%)** and **Who is inspected**.